**Q: Once I have a Zoom frame as a QImage, how does it get from the frame callback onto the screen safely?**

The Qt renderer in the Zoom plugin's Video SDK Linux guide hands it over through a signal. The frame callback emits `frameReceived(QImage)` with `img.copy()`, a step the guide marks as thread-safe. That signal is connected to the `updateFrame` slot, which converts the image with `QPixmap::fromImage` and calls `update()` to trigger a repaint. The drawing itself happens in `paintEvent`.

```cpp
emit frameReceived(img.copy());

void updateFrame(QImage img) {
    pixmap_ = QPixmap::fromImage(img);
    update();  // Trigger repaint
}

void paintEvent(QPaintEvent*) override {
    if (!pixmap_.isNull()) {
        QPainter painter(this);
        painter.drawPixmap(rect(), pixmap_);
    }
}
```

The `emit` line sits at the end of `onRawDataFrameReceived`, and `pixmap_` is a `QPixmap` member of the widget.